**`TodoWrite` is in `BUILTIN_TOOL_NAMES`, so my session has it, right?**

Not necessarily. Being listed in the TypeScript Agent SDK's `BUILTIN_TOOL_NAMES` (alpha, v0.3.301 or later) says nothing about a given session, and `TodoWrite` is listed even though it's disabled by default. For the tools a session actually has, read the `tools` array of its `SDKSystemMessage`. That array differs from the constant in two ways: it includes MCP tools, and it lists the Agent tool as `Task`. Map each name through `LEGACY_TOOL_NAME_ALIASES`, the record of earlier names to current ones, before comparing.

```typescript
// systemMessage is the session's SDKSystemMessage
const current = systemMessage.tools.map((name) =>
  Object.hasOwn(LEGACY_TOOL_NAME_ALIASES, name)
    ? LEGACY_TOOL_NAME_ALIASES[name]
    : name,
);
```